**Q: Got a 400 right after my code removed `caching` from the advisor tool mid-conversation. Related?**

It can be. `caching` sits inside the definition of the advisor tool (beta, Messages API), so adding or removing it is an edit to `tools`, and such an edit can make the next request return a 400 error. Toggling also causes cache misses on the advisor side, where the advisor model's transcript is cached between calls.

Decide before the first request and send the same setting throughout the conversation. If you expect a long agent loop, include `"caching": {"type": "ephemeral", "ttl": "5m"}` from the start. For a short task, omit it on every request.